# Reference card: the two federation scopes without a workspace prefix

A federation rule in Workload Identity Federation (WIF) on Claude Platform has an `oauth_scope`, the setting that defines which endpoints its short-lived tokens can call. Of the five possible values, three begin with `workspace:`, namely `workspace:developer`, `workspace:inference`, and `workspace:manage_tunnels`. This card covers the remaining two.

| | `org:admin` | `flagged_messages:read` |
| --- | --- | --- |
| API opened | Admin API | Safety Cases API |
| Extent | Full access, apart from a few requests | The endpoint that reads a flagged message |
| What it reaches | Resources such as organization members, invites, workspaces, and API keys | A flagged message from any workspace in the organization |
| Service account role | `organization_role=admin` | `admin` organization role |

**What they share.** Both scopes depend on a target service account that holds the `admin` role. A service account whose `organization_role` is `developer` satisfies neither.

**When to use `org:admin`.** Choose it for a workload that automates the Admin API, such as a job that sends invites or creates workspaces. Point the rule at an `admin` service account.

**When to use `flagged_messages:read`.** Choose it for a workload that reads flagged messages through the Safety Cases API. The rule carries extra controls. Creation happens in the Claude Console and must be done by an organization admin. Afterward, nobody except an organization admin can edit the rule or change the signing keys of its issuer. Schedule an admin's time for the initial setup and for any later key change on that issuer.